The `ANTHROPIC_ADMIN_KEY` variable takes the Console Admin API key for an access test of the beta Safety Cases API on Claude Platform. In the Python SDK:

```python
import os
import anthropic

client = anthropic.Anthropic(api_key=os.environ["ANTHROPIC_ADMIN_KEY"])

cases = client.beta.compliance.review.cases.list(limit=100)
for case in cases:
    print(case.id, case.status.type, case.updated_at)
```

A 200 passes, even with nothing listed. A 401, 403, or 404 means the key cannot list Safety Cases: verify that the entire key was sent, create another Console Admin API key, and try again. If the new key gets 403 or 404, the API is not available to the organization.